`capabilities.thinking` in the Claude Models API has two layers: an overall `supported` flag, and a `types` object with a separate flag for each thinking type. For Claude Opus 4.8 (`claude-opus-4-8`), thinking is supported overall and the `adaptive` type is supported, but the `enabled` type is not:

```json
"thinking": {"supported": true, "types": {"enabled": {"supported": false}, "adaptive": {"supported": true}}}
```